**Q: What are "prefix checks" in the Claude API? My chat product has an edit button on past messages, so I'm wondering whether they affect me.**

They may. Prefix checks belong to preserved thinking in the Claude API, and they apply to edits made to earlier turns of a conversation, which is what an edit button produces. The behavior isn't uniform: which edits are checked depends on the model, and so does what happens when a check fails. There are two outcomes to handle, so code that covers just one of them is incomplete. Look up each model that your product uses at `https://platform.claude.com/docs/en/build-with-claude/preserved-thinking/prefix-checks.md`, which says which edits are checked, on which models, and how to handle both outcomes.